**I validated a customer-managed encryption key, got `success`, and never saw a webhook about it. Should I keep digging?**

You can stop there unless Messages API requests are failing. When you received no event for a key, a `success` from validation needs no further checks.

That validation is the way to catch up on encryption key events from organization webhooks (beta, Claude API), such as `external_key.failed` and `external_key.recovered`. Those events report that your key management service keeps refusing a key or that the key works again, but Anthropic can drop an event without telling you. So confirm your endpoint's `state` is `enabled`, list your organization's keys, and validate every key in the list.